To keep a favorite conversation from expiring, an editor at a publishing house would rename it or pin it every few weeks. A colleague did the same by flipping a connector off and on. Their company ran Claude Desktop as a third-party deployment with retention periods set.

Those habits stopped working in Claude Desktop v6.28899.2 (2026-11-19), which changed what counted as activity for `chatSessionRetentionDays`, `coworkSessionRetentionDays` and Free up space. An idle chat or Cowork task no longer lasted one more period each time a person turned a connector or tool on or off. Renaming it, pinning it or moving it to a project no longer counted as activity either.

Sending a message did count. The editor needed to send a message in the chat she wanted to keep active.